Can an archived Claude Managed Agents (beta) environment be brought back into use? No: the API has no unarchive, so the read-only state is final. A team retiring an old environment should be sure that no future session needs it, since new sessions lose the ability to reference it, although existing sessions carry on. The call with this permanent effect is `POST /v1/environments/{environment_id}/archive`, named ArchiveEnvironment.